Priya leads a Python team at a logistics company. Claude pushes fixes to the team's pull requests, but the test suite can't run there: it needs a setup script and two environment variables first.

Those fixes come from PR Steward, which addresses review feedback and attempts to fix failing checks and merge conflicts. To give PR Steward a setup script, environment variables, or different network access, Priya uses an organization-shared environment. On the **Claude Ship** page (Organization settings > Claude Ship), she selects it as the **Default environment** under **Where it runs**.

The mobile repository needs a different setup, so she opens its **Edit** dialog and clicks **Change** beside **Environment**, which overrides the default for that repository alone. Priya has the Owner role; someone with only the Claude Ship Admin permission asks an Owner to choose the environment.